At a bike-share operator, an engineer manages the Kubernetes credential for a fleet assistant by hand and is about to overwrite the stored value with a replacement.

On a Helm install of a Claude Enterprise MCP tunnel where you create the connect token's Secret yourself, the new token belongs in a new Secret. The old Secret's name can then be set again if the new pods don't become Ready. This command prompts for the token and creates a Secret with a timestamped name:

```bash
(
  printf 'Connect token: '; read -rs TOKEN; echo
  [ -n "$TOKEN" ] && printf %s "$TOKEN" |
    kubectl -n mcp-tunnel create secret generic "tunnel-connect-$(date +%Y%m%d%H%M)" \
      --from-file=connect-token=/dev/stdin
)
```

`kubectl` prints the name of the Secret, which the engineer needs for the next step, setting `tunnel.connectTokenSecret`. An install with another install name uses that name in place of `mcp-tunnel`. If a secrets tool writes the token, the existing Secret is kept instead.